Suppose a marketer wants feedback on a set of campaign drafts from stakeholders who have never signed up for Claude. Those reviewers can still see the work, because viewing it through a shared link requires no Claude account. The marketer gets that link on Claude.ai by publishing the artifact, the interactive piece Claude created to display the drafts, and then sends the resulting URL to teammates or anyone else involved.